**Q: A colleague told me there's one master switch, `betaFeaturesEnabled`, for all the beta stuff in our third-party Claude Desktop rollout. Should I build our config around it?**

Use the per-feature keys instead, because that switch was deprecated. Claude Desktop v1.13576.0 (2026-06-16) added the `betaFeaturesEnabled` managed configuration key for third-party (3P) deployments, and setting it to false disabled every beta feature in the deployment, including the Chat tab.

Two days later, v1.14271.0 (2026-06-18) deprecated it in favor of `chatTabEnabled`, which controls the Chat tab, and `chatAdvancedFileAnalysisEnabled`, which lets Claude analyze attached files by running code in a sandbox scoped to the session's attachments and is off by default. That release also made the Beta label in the Setup window informational only, and removed the Beta label from the built-in Microsoft 365 connector presets.